Agents pushing code at night and over weekends lifted the baseline of CI activity at Anthropic, yet the load did not even out. It kept arriving in bursts, since a significant share of PRs were still driven and approved by human engineers. Sachin Malhotra described both effects in "Agentic coding is straining CI," his September 14, 2026 article about how Anthropic scaled the test impact analysis service that chooses tests for each PR.